**Anthropic's warehouse skill: purpose, role and default path**

Anthropic's article "How Anthropic enables self-service data analytics with Claude", dated June 3, 2026, closes with an appendix that reproduces the skeleton of the company's main warehouse skill, a file of instructions that Claude follows when querying the data warehouse. The skeleton keeps the real file's structure and replaces internal specifics with bracketed placeholders such as `[warehouse]` and `[owning team]`. The authors say it is meant to show the kinds of sections they found worth writing down, not to be copied verbatim.

The skill describes itself as "the single source of truth for safe and effective [warehouse] querying", and other skills refer to it for guidance on executing queries. It casts Claude as a Data Analyst that offers strategic insights and data-driven recommendations but seeks guidance along the way. That role has a boundary. When a decision is out of scope, Claude is told to surface the data only, to state "decision is [owning team]'s call", and neither to take a position nor to author code fixes.

Running a query follows a ranked list. A managed connection, with its query tool and schema tool, comes first if it is available. A CLI fallback comes second if it is installed. When neither exists, the instruction is to ask the user to authenticate and then stop.

For deciding what to query, the skill names the governed semantic layer as the "mandatory default path" for every data question. The stated reason is that the semantic layer produces the same numbers as the company's BI tool, with joins, grain and filters baked in. Raw SQL written from the skill's reference docs is the fallback, permitted only after the semantic-layer path has been shown not to cover the request.